`client.Beta.Organization.Analytics.Users.List` belongs to the beta organization analytics resources of the Anthropic Go SDK (anthropic-sdk-go). The method accepts a context and a query typed `anthropic.BetaOrganizationAnalyticsUserListParams`, sends GET /v1/organizations/analytics/users, and returns user activity records as `*pagination.PageCursor[anthropic.BetaAnalyticsUserActivity]` plus an error. `List` is the only method on this analytics resource.

```go
client.Beta.Organization.Analytics.Users.List(ctx context.Context, query anthropic.BetaOrganizationAnalyticsUserListParams) (*pagination.PageCursor[anthropic.BetaAnalyticsUserActivity], error)
```